Tunnel access restriction for a Claude Enterprise MCP tunnel is Anthropic's responsibility, with the aim that only Anthropic can send requests through the tunnel. Anthropic is also responsible for directing Claude's requests only to tunnels that the organization owns. The organization has its own duty inside its network, which is to restrict network access to the proxy (the component that decrypts requests and forwards them along routes) and to the MCP servers behind it.